**Where to tell Claude what to do after a tool runs**

Sales figures come back from a reporting tool, and the developer wants Claude to compare them with last month's. Writing that request into the tool's output invites trouble on the Claude API, since Claude may flag it as prompt injection. Model support affects which alternatives are open. On supported models, the request can travel in a mid-conversation system message. The other location is a `user` turn that follows the `tool_result` block, which is the block that returns the tool's output to Claude.